After switching models, the developer of an HR-policy chatbot sees that her predicted bill for reused prompt content no longer lines up. Her formula charges one tenth of the input price whenever the handbook is served from cache, whatever the model.

With prompt caching, the read price is a share of base input price, and the share depends on the model. It is 2.5% on Claude Fable 5.2, Claude Mythos 5.2, Claude Fable 5.1 and Claude Mythos 5.1. It is 5% on Claude Opus 5.6, Claude Opus 5.5, Claude Sonnet 5.6 and Claude Sonnet 5.5. Outside those exceptions it is 10%.

Her formula was right for Claude Haiku 4.5, where 10% of $1 gives $0.10 / MTok. On Claude Opus 5.6, 5% of $4 gives $0.20 / MTok, half of what a flat tenth predicts. The formula needs a per-model percentage.